The single agent loop kit's README lists what was not run on a real model: the merge and upkeep steps, the finished `single_loop/` version of the support-desk example, tasks t18 and t19, starting from a repo with no eval, and the kit on any system other than the example. It adds that the wording of the single-agent-loop skill changed after the second of the two real-model runs, and that no session had yet followed the reworded steps.